**Base image and packages for a Zoom Meeting SDK Linux container?**

The Ubuntu Dockerfile in the Meeting SDK Linux reference of the partner-built Zoom plugin (anthropics/knowledge-work-plugins) starts from `ubuntu:22.04`. It sets `DEBIAN_FRONTEND=noninteractive` to prevent interactive prompts. One `RUN` step then installs the build tools (`build-essential`, `cmake`), the X11/XCB libraries that the SDK requires, the libdbus, libglib, libgbm, libgl and libdrm packages, the curl and OpenSSL packages, `pkg-config`, and the audio packages `pulseaudio` and `pulseaudio-utils`. The same step clears the apt lists afterward.

```dockerfile
FROM ubuntu:22.04

# Prevent interactive prompts
ENV DEBIAN_FRONTEND=noninteractive

# Install dependencies
RUN apt-get update && apt-get install -y \
    build-essential cmake \
    libx11-xcb1 libxcb-xfixes0 libxcb-shape0 libxcb-shm0 \
    libxcb-randr0 libxcb-image0 libxcb-keysyms1 libxcb-xtest0 \
    libdbus-1-3 libglib2.0-0 libgbm1 libxfixes3 libgl1 libdrm2 \
    libcurl4-openssl-dev openssl ca-certificates pkg-config \
    pulseaudio pulseaudio-utils \
    && rm -rf /var/lib/apt/lists/*
```